**Dynamic workflows and `skills.store`: two one-way steps in Managed Agents 0.20.0**

Dynamic workflows and the `skills.store` setting each narrow the way back from self-hosted Claude Managed Agents 0.20.0. Workflows are on by default, and once the first run has happened, rolling back means restoring a backup and losing whatever was written later. `skills.store` keeps skills in a bucket, and after servers run with it, releases 0.18.0 and earlier don't start on that database. Until you're sure that you'll keep 0.20.0, leave `skills.store` unused and turn workflows off. On Kubernetes, the setting goes under `server.config` in the new release's server values file:

```yaml
server:
  config:
    workflows:
      enabled: false
```